**The firmware setting that Cowork needs on Linux**

Longer agentic tasks in the Linux beta of the Claude desktop app run inside a virtual machine, and that virtual machine depends on hardware virtualization being enabled in the computer's firmware settings. With the setting off, the Cowork feature that runs those tasks can't be used, and the app displays "Cowork requires hardware virtualization (KVM)". Enable the setting in firmware and restart the Claude desktop app, which evaluates Cowork's requirements only once, at launch.